An upload that starts in parts and never finishes does not linger in a customer-held Amazon S3 bucket set up by Terraform for Enterprise Frontier Safeguards (EFS). Seven days after initiation, the bucket-wide rule `anthropic-abort-incomplete-multipart` aborts it. Expired delete markers are removed across the bucket by `anthropic-expire-delete-markers`. Inventory reports last 14 days, with 3 days for noncurrent versions, under `anthropic-inventory-report-expiry` (`inventory/`) and `anthropic-safeguards-inventory-report-expiry` (`safeguards-data/inventory/`). Noncurrent versions of retained data in `slab/`, `media/` and the same folders under `safeguards-data/` go after 3 days, through four rules whose ids end in `-noncurrent-expiry`.